**Which role do tool results use in the Claude API?**

After an application runs the tools that Claude requested, it has to return the output within the conversation history. Although code produced that output, it travels to Claude as a user message. The reply in which Claude asked for the tools is stored first, as an assistant message. A Python loop with application-defined helpers `add_assistant_message`, `run_tools` and `add_user_message` follows this order, where `response` is Claude's reply:

```python
add_assistant_message(messages, response)
tool_results = run_tools(response)
add_user_message(messages, tool_results)
```